**`null` versus omitted `plugin_ids` on a Claude Tag Bundle update: same thing?**

They do opposite things. With Update Bundle Plugins (Claude Tag API, beta, Claude Enterprise only), a body that omits `plugin_ids` leaves the Bundle's plugins untouched, while `null` wipes them all. An empty list wipes them too, written `[]`, or `[]string{}` in Go, `List.of()` in Java and `--plugin-id '[]'` in the CLI.

```json
{"plugin_ids": []}
```

A list of IDs replaces the current list, and repeated IDs are ignored. Treat that list as the complete set you want, because every plugin missing from it gets removed, and you can't always add a removed plugin back.